# What Chat and Cowork Have in Common in Claude for Government

The Claude Desktop application on Claude for Government offers three ways to work: Chat for simple conversations, Cowork for longer tasks with a local workspace folder, and Code for software development. Chat and Cowork differ in purpose, but projects and artifacts belong to both.

## Projects

A project collects instructions, links, and folder references, and it is stored on the user's own device. Chat and Cowork draw on a single list of projects, so a user does not maintain one set for conversations and a second set for tasks. That list belongs to one person, because projects are not shared between users.

Each project has a memory, which carries short notes such as preferences and decisions from one session to the next. A Chat conversation that takes place inside a project can read that project's memory.

## Artifacts

An artifact is an interactive page that Claude writes and that Claude Desktop displays. Users get artifacts in Chat and in Cowork alike.

The place where an artifact is shown matters for administrators. Claude Desktop uses a sandbox, a dedicated local virtual machine, for the shell commands and code that Claude runs in Chat and Cowork. Artifacts are displayed on the user's device, outside that sandbox. As a result, turning off the **Advanced file analysis in Chat** setting does not remove them, and a user in Chat can still receive an artifact while the setting is off.